**`output_config.format` for judge calls**

`output_config.format` is the Claude API setting for structured outputs, and it takes a JSON schema. In an eval, it is the preferred way to get a verdict from the judge call, the model call that grades an output. A schema makes the parse deterministic when `stop_reason` is `end_turn`. The alternative, a prompt saying "respond with only JSON", fails often enough to matter because of unescaped quotes in the explanation.